Once a contract has been marked up with proposed edits, the next job is presenting those edits to the other party. That calls for knowing which changes matter most, having a reason for each, and holding compromise language ready where there is room to move. By continuing the same conversation, a user can ask Claude to convert its redlines into a negotiation strategy of this kind, such as an email with a collaborative tone that is still clear about requirements.